A regional sales lead named Tomás suspects that his reps' to-do lists are piling up, and he wants to know how many items were finished, how many were thrown out, and how many are still waiting. The manager-report skill in the Common Room plugin answers with two kinds of task metric.

`tasksMarkedDone` and `tasksDisqualified` count the segment tasks a rep completed or disqualified. They group by `rep`, `team`, `segment` or pairs of these. `tasksOpen` and `tasksAssigned` work differently: they count tasks assigned now, taken from the latest daily snapshot. These two group only by `rep` or `team`, and they take `time.asOf`.

To show Tomás whether the backlog moved, the skill has Claude query `tasksOpen` by `["rep"]` with `time.asOf` set to today and again to a week ago, then report the change.